**Q: Got several browser `tool_use` blocks in one turn from the Claude Messages API. OK to run them in parallel? And does every result need `toolset_name`?**

Run them in order. With the client toolsets `browser_toolset_20260801` and `computer_toolset_20260801`, several calls to member tools (the individual tools in the set) within one turn form a batch action. Your application executes the calls one after another, in the sequence they arrive.

As for `toolset_name`, the field whose value is `browser` or `computer` on a member's `tool_use` block, only member results echo it. A result for a browser member carries it, while a result for one of your own custom tools does not.